Audit log export lives in claude.ai, on the Data and privacy page under **Organization settings** (`https://claude.ai/admin-settings/data-privacy-controls`). It produces a CSV download of organization events, and the people who can use it are owners and primary owners. It is its own feature and is not part of Anthropic's Compliance API, which is the programmatic route to an organization's Activity Feed.